**`managed-mcp.json` in cloud and desktop sessions**

`managed-mcp.json` gives administrators exclusive control over Claude Code's MCP servers, but its effect on connectors depends on the kind of session. On the host that runs a cloud session, such as a self-hosted runner host, the file suppresses that session's connectors whether or not `allowAllClaudeAiMcps` is set. The connectors that the Claude desktop app delivers to its local and SSH sessions are out of reach of any `managed-mcp.json`.